The connection check in the console is the only way, in Claude Tag federated agent access, to have Anthropic send a token to your gateway before Claude does. There is no way to request a test token for your own use. To test end to end, follow the Verify step for the connection type you set up: a gateway, an AWS role, a Google Cloud identity, or an authorization server.